**The `fixed-assets` entry type**

`fixed-assets` is the type that the `journal-entry` skill in Anthropic's finance plugin uses for depreciation and amortization of fixed assets and intangibles. Claude is told to pull the fixed asset register or depreciation schedule and calculate the period's depreciation by asset class and method, with straight-line, declining balance and units of production listed as methods. The entry debits depreciation expense by department or cost center and credits accumulated depreciation.